**Q: What do the issuer and subject of a Claude Tag identity token look like?**

The issuer is `https://identity.anthropic.com/agents`. Every token's subject starts with your organization's subject prefix and ends with the ID of one agent, which is Claude's identity in one Slack channel:

```text
wimse://identity.anthropic.com/org/<your organization ID>/agent/<agent ID>
```

The organization ID between `/org/` and `/agent/` also appears as the value of the token's `tenant` claim. When you connect Claude Tag to Google Cloud, the issuer becomes the issuer URL of your workload identity provider, and the subject is what the provider's attribute condition checks. Both the **Issuer** and your **Subject prefix** are shown under **Cloud roles** when you click **Connect a Google Cloud identity**.